An account executive at a Zoom partner tells the in-house developer that a sales opportunity filed with Zoom last week needs correcting, and the developer wants to read it first and then change it. In the Zoom Commerce API, as inventoried by the partner-built Zoom plugin in the GitHub repository anthropics/knowledge-work-plugins, one path in the Deal Registration tag serves both needs, with the HTTP method deciding the action:

```
GET   https://api.zoom.us/v2/commerce/deal_registrations/{dealRegKey}
PATCH https://api.zoom.us/v2/commerce/deal_registrations/{dealRegKey}
```

The GET operation, `getDealRegDetails`, gets the details of a deal registration by registration number. The PATCH operation updates an existing deal registration. Its operation ID is `Updatesanexistingdealregistration`, which doesn't follow the short camel-case style of IDs such as `getDealRegDetails`, so a developer searching by ID needs that exact spelling.